Two colleagues at a design agency disagree about how to bring an AI teammate into their work. Priya, the studio manager, wants to message it in the agency's Slack channel. Tom, the developer, would rather build something himself and decide which tools it uses.

Claude Academy's collection "Building effective human-agent teams" presents two ways to get started, and each matches one of them. The first is to build a human-agent team with Claude Tag: Priya checks that Claude Tag has been added to the Slack channel and sends it a first message. The second is to build your own multiplayer agent with Claude Managed Agents, a suite of APIs for production-ready agents in which Tom defines the tools, environments and success criteria. The collection has resources for both routes.